`diligence-issue-extraction`, a skill in the corporate-legal plugin of Anthropic's claude-for-legal repository, has a rule for gray-zone findings, meaning those that might need a closing action or might instead be a post-closing covenant. Claude is told to hand them to `closing-checklist` with a flag, since that skill can drop an item if the purchase agreement says otherwise. The stated reasoning: "Under-handoff is a one-way door; over-handoff is corrected in review."